**Need three answers for an architecture review of Claude's fine-grained tool streaming: maturity, platforms, data retention.**

Maturity: the feature, which streams a tool's input unbuffered and unvalidated when `eager_input_streaming` is `true` on that tool, has stable status.

Platforms: it is stable on each of these seven:

- Claude API
- Amazon Bedrock
- Amazon Bedrock (bedrock-runtime)
- Claude Platform on AWS
- Claude Models on Google Cloud (Anthropic managed)
- Claude Models on Google Cloud (Google managed)
- Microsoft Foundry

Data retention: fine-grained tool streaming is eligible for zero data retention (ZDR). That eligibility has a caveat worth recording in your review, which is that restrictions apply to Covered Models.